**Message content and the prompt cache**

Message content belongs to the last of the three Claude API prompt-cache tiers (tools, system, messages). Changing it invalidates the messages cache and never disturbs the cached tool definitions or system prompt. Images and the `tool_choice` parameter have the same reach. A request can therefore set a different `tool_choice` than the previous one and still read tools and system from cache, though it gives up the cached messages.